SEP-1034, SEP-1036 and SEP-1330 are the Specification Enhancement Proposals (SEPs) about elicitation in the Model Context Protocol (MCP), and all three are Final Standards Track proposals. SEP-1034, created 2025-07-22, supports default values for all primitive types in elicitation schemas. SEP-1036, created the same day, covers URL mode elicitation for secure out-of-band interactions. SEP-1330, created 2025-08-11, brings elicitation enum schema improvements and standards compliance.